**Q: We have plenty of logs from an older Claude model. Can I reuse them to test preserved thinking before moving to Claude Fable 5.2?**

Capture the test slice on the target model. With preserved thinking, a thinking block's `signature` holds a record of the conversation that produced it, and the Claude API verifies that record when the block is replayed. A block minted by a model without preserved thinking carries no such record. Replaying that capture can never show a prefix break (a mismatch caused by changing something earlier in the conversation), however much your harness edits history.

The replay script `drop_block_probe.py` prints the model ids found in the capture. Read them and confirm they match the model you are moving to.